**Having an agent always use the newest release of a skill**

To let a Claude Managed Agents agent pick up skill updates without editing the agent's Terraform configuration each time, don't state which version of the skill it should use. The Anthropic Terraform provider publishes a fresh version of an `anthropic_skill` whenever an apply changes one of the skill's files. An agent runs with whichever is latest as long as the skill is listed without a `version` in the agent's `skills` argument.